Raising a support ticket from within Claude, managing PineAI agents, handling chat sessions and looking after scheduled business reports are tasks open to merchants with a Pine Labs account. These actions sit alongside the ability to view account data such as stores and settlements. All of them are offered by the Pine Labs One connector in the Claude plugin marketplace.